A session launched from a Claude Code deep link (a `claude-cli://` URL) is governed like any other Claude Code session. The permission rules for the selected directory apply in the usual way, and so does that directory's `CLAUDE.md`. Claude Code can also ask the user to trust the directory first, before work in it begins.